Two services at a street-parking app need Claude API access without a key. The developer put both into one trust entry in the Claude Console: a subject that fits the first service and a claim value that fits the second, expecting either to be enough. Now both are rejected.

In a Workload Identity Federation rule, matchers work as a logical AND. A rule can combine `subject_prefix`, an exact `audience`, a `claims` map of exact values and a Common Expression Language (CEL) `condition`, and every configured matcher must pass before Anthropic accepts the JWT. Each service's token satisfies only one of the two.

The developer can create one rule per service, since an issuer can have many rules, or express the complex logic in `condition`. Reducing the rule to `audience` alone is not an option: at least one of `subject_prefix`, `claims` or `condition` must be set.